`client.beta().organization()` is the beta namespace of the Anthropic Rust SDK that holds organization administration. Beneath it are resources for invites, users, workspaces, service accounts, external storage, the workspaces of federation rules, and data controls for Google projects. All of these resources call endpoints under `/v1/organizations/`. A method accepts one typed params struct named for its operation, such as `InviteListParams`, and awaiting the call yields that method's return type.

```rust
// params is an InviteListParams; returns Page<BetaOrganizationInvite>
client.beta().organization().invites().list(params).await
```